**Silence is not completion in Claude Managed Agents**

Imagine a code review session that prints half of its findings, after which the Python loop simply runs out of events and returns normally. The turn may still be in progress, since a Managed Agents server-sent events (SSE) stream can end cleanly before the agent is done, just as it can fail with an error. A client therefore tracks whether it has actually seen a turn-ending status. If neither `session.status_terminated` nor a `session.status_idle` with a stop reason other than `"requires_action"` was read, it reconnects by calling `client.beta.sessions.events.stream` once more.